The `anthropic` package (Python SDK, installed with `pip install anthropic`) and the `@anthropic-ai/sdk` package (TypeScript SDK, installed with `npm install @anthropic-ai/sdk`) send a first message to Claude Opus 5.6 in the same way. The client is created with no arguments, `client.messages.create` receives `model`, `max_tokens` and `messages`, and the reply is in `message.content`. TypeScript awaits the call.

```python
import anthropic

client = anthropic.Anthropic()
message = client.messages.create(
    model="claude-opus-5-6",
    max_tokens=1024,
    messages=[{"role": "user", "content": "Hello, Claude"}],
)
print(message.content)
```

```typescript
import Anthropic from "@anthropic-ai/sdk";

const client = new Anthropic();
const message = await client.messages.create({
  model: "claude-opus-5-6",
  max_tokens: 1024,
  messages: [{ role: "user", content: "Hello, Claude" }]
});
console.log(message.content);
```